Which publicly available model was used, what the prompts were and what did not work are all recorded for each Claude Code setup, skill or demo that Anthropic's DevRel team shares. The same per-entry `README.md` also states what the entry shows, includes a demo, explains how to run it and lists its limitations. A pre-flight checklist comes before any addition. In anthropics/claude-code-playground, the README pattern is `_template/README.md` and the checklist is `_template/PREFLIGHT.md`.